**`/contact_center/outbound_campaign/campaigns` in the Zoom Contact Center API**

This path is the collection of outbound campaigns. GET on it lists campaigns and POST on it creates one. With a `{campaignId}` appended, the path addresses a single campaign, which GET retrieves, PATCH updates and DELETE deletes. The Zoom plugin's rest-api reference in anthropics/knowledge-work-plugins gives these operation IDs:

```
GET    /contact_center/outbound_campaign/campaigns                listOutboundCampaigns
POST   /contact_center/outbound_campaign/campaigns                createOutboundCampaign
GET    /contact_center/outbound_campaign/campaigns/{campaignId}   getOutboundCampaign
PATCH  /contact_center/outbound_campaign/campaigns/{campaignId}   updateOutboundCampaign
DELETE /contact_center/outbound_campaign/campaigns/{campaignId}   deleteOutboundCampaign
```